**Telling a finished turn from a waiting tool call**

A managed agent on Claude Platform can stop because its turn is over, either completed or interrupted by you, or because one of its tool calls is waiting for your answer. Both cases arrive as the same `session.status_idle` event, so an app that quits at the first idle event may abandon unfinished work. The field that separates them is `event.stop_reason.type`, which holds `end_turn` in the first case and `requires_action` in the second.

```python
# Python SDK; event comes from the session's event stream
if event.type == "session.status_idle":
    needs_answer = event.stop_reason.type == "requires_action"
```